**Stopping a recurring Zoom series by count or by date**

A recurring Zoom meeting can finish after a set number of occurrences or on a chosen date, and the Meeting Automation guide in the partner-built Zoom plugin for Claude demonstrates one of each. Its "Daily Standup" example stops after 90 occurrences, while its "Weekly Team Sync" example stops at the timestamp `2024-12-31T00:00:00Z`. Both limits go inside the `recurrence` object of the create request. The count uses `end_times` and the date uses `end_date_time`:

```javascript
end_times: 90  // 90 occurrences
```

```javascript
end_date_time: '2024-12-31T00:00:00Z'
```